Saving a chat in a meal-kit ordering agent means keeping rows whose role is `user` or `assistant` and discarding the rest. A pantry-checking sub-agent saves its transcript the same way. After a restart, sessions on Claude Fable 5.2 no longer keep their reasoning.

The discarded rows were mid-conversation `role: "system"` messages, such as a note that the delivery day had changed. On the Claude API these join the record that preserved thinking checks later `thinking` blocks against, so a replay without them no longer matches.

Every such message has to be persisted with the transcript and sent again on later requests. That covers plain ones and turn-scoped ones marked `"clear_at": "next_user_message"` (beta `mid-conversation-system-clear-at-2026-08-21`), even after they have cleared. The sub-agent's transcript follows the same rule, so both storage filters need to keep the `system` rows.